**Failed background summary: have I lost anything, and can I retry?**

*New to this. What happens to my Claude conversation if the background summary doesn't come out?*

Your conversation is intact, because background compaction (a Claude API beta, `compact-2026-09-04`) leaves it running on the full history until a summary is swapped in. You detect the outcome from `stop_reason`: only `"compaction"` means a summary block was produced. Any other value means there is no summary and the request has failed, so keep the history as it is. In Python, with `summary` as the response and `sent` as the number of messages it covered, guard the swap:

```python
if summary.stop_reason == "compaction":
    history[:sent] = [{"role": "assistant", "content": summary.content}]
```

After a failure nothing is pending, so you may start a new compaction request.